**Q: If a Claude Code cloud session can push to GitHub, my token must be sitting somewhere inside that VM, surely?**

Not in Anthropic-hosted environments. There, your GitHub credentials stay encrypted on Anthropic's servers and never enter the VM, the virtual machine where the Claude Code cloud session runs. When the session performs a GitHub operation, the request goes from the VM through the GitHub proxy, and the proxy attaches your credential on the server side. That is how the session can work with your repositories without holding the credential itself. This description applies specifically to Anthropic-hosted environments, which is where cloud sessions run by default unless they are routed to your organization's self-hosted environment.